**Since adding async tools, tool result clearing keeps busting my cache. Why?**

I run `clear_tool_uses_20250919` context editing on the Claude Messages API. I expected finished async calls to be cleared like any other tool use.

**Answer:** That edit never removes them. An async call, one you answered with `status: "running"` and completed later, stays in place with all of its results even once it has ended. Those retained results can hold the prompt above an `input_tokens` trigger, which is the default trigger type. While you're over it, each new ordinary tool result can cause an older one to be cleared, and every such clearing invalidates the prompt cache. Set `clear_at_least` so that clearing happens in larger batches instead of one result at a time.